# Terraform on Claude Models on Google Cloud (Anthropic managed)

The Anthropic Terraform provider selects a cloud platform through its `platform` argument. The value `"google_cloud"` selects Claude Models on Google Cloud (Anthropic managed). The other two values, `"aws"` and `"bedrock"`, select Claude Platform on AWS and Claude Managed Agents on Amazon Bedrock.

## The provider block

A Google Cloud configuration names the platform, the project and the workspace. Every one of the three is required:

```hcl
provider "anthropic" {
  platform             = "google_cloud"
  google_cloud_project = "my-project-id"
  workspace_id         = "wrkspc_01AbCdEf23GhIj"
}
```

## Which workspace to name

The Default Workspace is a valid target, so you can begin without creating one. Its ID still has to appear in the block, because `workspace_id` is required on this platform. If you want a different workspace, there are two ways to make one. You can create it in the Claude Console, or you can create it with the `anthropic_workspace` resource in a configuration separate from the one that uses it.

## Identity and roles

Authentication goes through Application Default Credentials. The account behind those credentials needs an IAM role on the Google Cloud project.

The role that is needed depends on how far a resource reaches. Some resources act on the whole organization, and `anthropic_external_key` and `anthropic_workspace` are two examples. Those require `roles/claude.admin`.

This affects the workspace choice directly. A team that creates its workspace with `anthropic_workspace` must run that separate configuration under an account that holds `roles/claude.admin`. The configuration that later works in the workspace then lists the resulting ID in its own provider block.